**The agent says it wrote the file, but it isn't listed**

A construction-estimating tool asks an agent on a self-hosted Claude Managed Agents server for a cost workbook and a materials list. The agent reports writing both under `/mnt/session/outputs`, yet only one is available to download, and the developer wants to know whether the server failed to keep the other.

Outputs that the server couldn't store are reported as `session.error` events. After waiting for outputs to sync, list the session's events filtered to that type, sending both `managed-agents-2026-04-01` and `self-hosted-files-2026-12-09`, the beta for the self-hosted Files API preview. In the Python SDK, with `client` pointed at the server:

```python
betas = ["managed-agents-2026-04-01", "self-hosted-files-2026-12-09"]
events = client.beta.sessions.events.list(
    session_id, types=["session.error"], betas=betas
)
for event in events.data:
    print(event)
```

This check sits between waiting for the sync and downloading the files.